**What exactly disappears when I call `DELETE /v1/user_profiles/{id}` on the Claude API, and is there a way to restore it later?**

There is no restore, because a delete can't be undone. A user profile is the record, with a `uprof_` ID, that you create for one end customer. Deleting it removes the profile and the details you supplied for it, including `name`, `external_user_details` and `metadata`.

Two things survive. Anthropic's trust and safety records about that user profile ID are not removed. Your workspaces also stay, along with the data stored in them, such as files and message batch results.

In the Anthropic Python SDK, where `profile_id` holds the `uprof_` ID you stored:

```python
client = anthropic.Anthropic()

deleted = client.user_profiles.delete(profile_id)
```